A customer of a plumbing company has written twice about a leak that came back after a repair. Leah, who answers the messages, needs the technician Sam to see the thread, but a note to Sam must not go out to the customer.

The `comment-for-team` skill in the Conversations & SMS for GoHighLevel plugin, made by MakeBox for Claude, fits here. It adds an internal comment to a GoHighLevel conversation, and only the team sees that comment. It can also include a mention of a colleague if the user wants one. Its description says to use it when someone says "tell the team," asks to add an internal comment, or asks to tag or mention someone. Leah can ask Claude to add an internal comment about the repeat leak and mention Sam.